**Q: I remember Claude Code always saying `Unable to connect to API (ECONNREFUSED)`. Now I see "Connection refused" with a different code. Is that a new kind of failure?**

It's the same kind of failure with newer wording. Before v2.1.227, each coded connection message read `Unable to connect to API` followed by the code, as in your example. Later versions name the kind of failure for the common codes.

One message can also carry more than one code. `Connection refused` can show `ConnectionRefused` or `ECONNREFUSED`, and `Can't reach the API server` can show `ENOTFOUND` or `FailedToOpenSocket`. The older form hasn't disappeared: a code that Claude Code doesn't recognize still appears as `Unable to connect to API` with the code in parentheses.